**Our Entra Global Administrator doesn't use Claude and won't sign up. Does that rule out the Microsoft 365 connector for us?**

It doesn't. Your administrator can do a manual setup directly in Microsoft Entra ID, adding the connector apps and granting admin consent there without a Claude account. The same path is the one to take when you need to troubleshoot the app install and permissions setup.

The process puts two service principals in your tenant: M365 MCP Client for Claude and M365 MCP Server for Claude. A service principal establishes a service-level identity for an app registration. With these two in place, the connector's apps can access and interact with your organization's data and resources through the Microsoft Graph API.